`Circular $ref detected` is text in the message of a `400 invalid_request_error` from the Claude API. It appears when a custom tool's `input_schema` contains a recursive `$ref`, meaning a reference cycle such as a schema that refers to itself, and the tool's `allowed_callers` includes a code execution tool version. Such tools cannot be enabled for programmatic tool calling, the feature where Claude calls tools from code (`code_execution_20260120` or later). For direct tool calling, the same schema is accepted.